**Q: I'm new to Claude Managed Agents. Can I go straight to creating a session? And when I tweak the prompt, should I make a fresh agent?**

No on both counts. In Claude Managed Agents (beta), an agent is a persisted configuration holding the model, system prompt, tools, MCP servers and skills. Creating it with `POST /v1/agents` is the required first step, and every session made with `POST /v1/sessions` references it.

To change the prompt later, update the existing agent with `POST /v1/agents/{id}`. An update that changes the agent produces a new version. Running sessions keep the version they were pinned to, and new sessions get the latest unless they pin one with `{type: "agent", id, version}`. For an agent managed as a file with the CLI command `ant apply`, edit the file and re-run that command.